Evidence disappears at restart, which a boat-charter company's developer learns just in time. The itinerary agent's server, on self-hosted Claude Managed Agents 0.17.0, has been using the publicly known sample server API key, and the developer wants to find out whether an outsider used it.

The restart that applies the replacement key erases the logs, so capture them first. On Kubernetes:

```bash
kubectl -n cma-server logs -l anthropic.com/role=server --prefix --tail=-1 > incident.log
```

On Docker Compose, in the running release's Compose directory:

```bash
docker compose logs --no-color > incident.log
```

Logs are only part of the check. Revoke any environment key (`sk-ant-oat01-...`) that you don't recognize, and check your agents and vault credentials for changes. The documentation in the new archive has further checks for a leaked key. This applies to upgrades from 0.17.0 or earlier.